To cache as much as possible, the team behind a job-posting syndicator marks three tool results in a turn where Claude filled out a careers form through several browser actions in one batch. Later they want breakpoints elsewhere in the request and find only one left.

A Claude API request is limited to four cache breakpoints. In a batch action of the browser use or computer use toolset, a `cache_control` marker is accepted on any of the turn's member `tool_use` or `tool_result` blocks, but it takes effect at the end of the batch. Three markers in the same batch therefore behave as a single breakpoint while still consuming three of the four slots.

The team should use at most one `cache_control` marker in any such turn. The breakpoint ends up in the same place, and the other slots stay free.